**`ant` and its default target**

`ant`, the CLI used to create Claude Managed Agents and start sessions, targets the hosted service unless two variables redirect it to a self-hosted server. On the Docker Compose stack, `ANTHROPIC_BASE_URL` is the local address and `ANTHROPIC_API_KEY` is the server API key from `.env`:

```bash
export ANTHROPIC_BASE_URL=http://127.0.0.1:8400
export ANTHROPIC_API_KEY=$(grep '^CMA_SERVER__API_KEY=' .env | cut -d= -f2)
```

These exports help only while the shell remembers them. A shell that drops variables between commands needs both set anew in each `ant` command.